The director of a small community music school is looking at add-ons for his piano staff. His teachers have asked for two things: new material for reading practice, and help organizing lessons around whatever piece a student is learning. He wants to know whether one add-on covers both.

The Sight Reading plugin for Claude does, because it includes two skills, the named parts that each handle one job. The first, `piano-exercises`, writes new piano sight-reading exercises at a chosen level from 1 to 6. The second, `piano-lesson-plan`, plans a piano lesson and the week's practice for a student, and it works for any piece. A teacher who needs a page of unfamiliar music for a beginner is served by `piano-exercises`. A colleague preparing Thursday's lesson on a recital piece is served by `piano-lesson-plan`. Both come in the same plugin.